**Design note: which machine reads which setting in a Desktop SSH session**

An SSH session in the Claude desktop app involves two computers: the one that runs the app, and the remote host that runs Claude Code. Two restriction settings are read on different sides of that connection, and an administrator has to know which side before deploying either.

`disableRemoteControl` turns off Remote Control, and Claude Code itself reads it. In a Desktop SSH session, Claude Code runs on the remote machine and uses that machine's settings. An organization that deploys the key only to employees' computers therefore finds that Desktop SSH sessions can still connect to Remote Control. Among the settings that Claude Code does read, the restrictive value dominates: from Claude Code v2.1.339, `true` in any scope applies even if a higher scope sets `false`. Setting `false` keeps Remote Control available only when no other settings source turns it off.

```json
{
  "disableRemoteControl": true
}
```

`disableRemotePreviewScripts` works the other way around. It stops scripts from running when someone opens an HTML file in an SSH or WSL session, and the program that reads it is the desktop app. Its scope is managed settings only, and the app does not look for it on the remote machine or in the WSL distribution. A copy placed on the SSH host does nothing. The terminal Claude Code CLI ignores the key altogether. It is unset by default, which has no effect, and `false` does not turn scripts off. The Browser pane needs Claude Desktop v5.1231.0 or later to honor it, and the file pane needs v7.37095.0 or later.

```json
{
  "disableRemotePreviewScripts": true
}
```